A plan change can remove the beta file checks from a Claude Enterprise organization's Inference hooks without any message on the settings page. After the move, the file settings no longer appear, and **Check prompts and tool calls** can't be switched off. Those two restrictions also hold for a few other organization types. The plan that brings them, and that ends file checks on arrival, is the HIPAA-ready Enterprise plan.